A `configs` entry in the Claude Managed Agents toolset `agent_toolset_20260401` can give one tool a permission policy that differs from `default_config`. Below, the default is `auto` (the server evaluates each call), while `bash` gets `always_ask`, so its calls wait for your approval. Other enabled tools keep `auto`.

```json
{
  "type": "agent_toolset_20260401",
  "default_config": {
    "enabled": true,
    "permission_policy": { "type": "auto" }
  },
  "configs": [
    { "name": "bash", "permission_policy": { "type": "always_ask" } },
    { "name": "web_fetch", "enabled": false },
    { "name": "web_search", "enabled": false }
  ]
}
```